**Getting an HTTPS URL for a Zoom bot running locally**

Testing the sample Zoom Team Chat bot on a local machine calls for an HTTPS address, which later goes into Zoom Marketplace as the Bot Endpoint URL with `/webhook` appended. The Zoom plugin's guide (anthropics/knowledge-work-plugins) obtains one with two terminals. The first runs the Express server:

```bash
node server.js
```

The second exposes port 4000, and the HTTPS URL to copy comes from this command:

```bash
ngrok http 4000
```

The tool behind that second command is ngrok, installed beforehand with `npm install -g ngrok`.